**What does `generate_tool_call_response()` give back, and is it always appendable?**

*Experienced with the raw Claude API, new to the Python tool runner. Can I write `history.append(runner.generate_tool_call_response())` as one line?*

Split it in two and check for `None`. The method on the beta tool runner executes the tools and returns the `tool_result` user turn that matches the assistant turn you just received. A turn whose `stop_reason` is `pause_turn` has no such response, so the one-liner would put `None` into your history.

```python
tool_turn = runner.generate_tool_call_response()
if tool_turn is not None:
    history.append(tool_turn)
```

Make the call only after appending the assistant message, and only when `stop_reason` is `tool_use` or `pause_turn`.